**Q: New to this. When a content block delta comes back from Claude's beta Messages API, how do I tell text apart from JSON or a citation, and which field holds the data?**

Check the `type` field, then read the field that goes with it. A `BetaTextDelta` has `type: "text_delta"` and keeps its content in a `text` string. A `BetaInputJSONDelta` has `type: "input_json_delta"` and carries a `partial_json` string. A `BetaCitationsDelta` has `type: "citations_delta"` and a `citation` field, which can be a `BetaCitationCharLocation`, a `BetaCitationPageLocation`, a `BetaCitationContentBlockLocation` or one of two further types. A text delta looks like this:

```json
{"type": "text_delta", "text": "Hello"}
```

These three are members of the `BetaRawContentBlockDelta` union, which also includes thinking, signature and compaction deltas.